**Does zero data retention cover Claude Managed Agents? I assumed transcripts disappear once a session ends.**

They don't disappear. Sessions in Claude Managed Agents (beta) are stateful resources, and their transcripts persist until you delete them.

Managed Agents is not eligible for zero data retention (ZDR). There is one exception: self-hosted Managed Agents under Legacy ZDR. Outside that case, don't count on ZDR applying to your agent sessions.

To manage what is kept, store the events you want in your own logs and delete the sessions you no longer need.